The ticket at a ski resort operator read, "Make Claude check our lift-closure list before it acts." The developer assigned to it opened an empty repository and wondered whether the deliverable was a plugin, a prompt or a service.

It is a service. For a Claude Enterprise organization, Inference hooks hold prompts and tool calls, by default, for an allow or deny verdict before Claude processes them. Developing an integration means building the AI security server that Inference hooks call for those verdicts, so the lift-closure logic belongs in that server.

The server needs an `https://` URL on port 443, on a publicly routable host, reachable without redirects. Anthropic's network policy blocks ngrok and similar reverse tunnels, so even testing should happen on a domain the resort controls. Someone with the `organization:manage` permission, held only by the Owner and Primary owner roles, then connects it in claude.ai.